Users on a paid plan who want Anthropic's example skills in Claude.ai will find that all of them are already available there. Those who have written a custom skill can upload it as well. The steps for both using repository skills and uploading one's own are in a support article titled "Using skills in Claude," which the README of the anthropics/skills repository links to.